One year separates the release date, June 9, 2026, from the earliest possible retirement date, June 9, 2027, of Anthropic's verification-gated Mythos 5 model. The wording is "not sooner than", so retirement could come on that date or later but not before it. The model remains in service for verified organizations, which is why the status shown for Claude Mythos 5 reads "Active (verification required)".